**Which setting opens what? A map of network controls in Claude Managed Agents**

Network access in Managed Agents begins with the environment's policy. `unrestricted` gives full egress apart from a general safety blocklist. `limited` blocks egress until something opts in, and its three opt-ins reach different targets:

| Setting under `limited` | Default | `packages` | Declared MCP servers | `web_search` / `web_fetch` |
| --- | --- | --- | --- | --- |
| `allow_package_managers: true` | `false` | Required | Not its purpose | Adds no hosts |
| `allow_mcp_servers: true` | `false` | Not its purpose | Permits configured endpoints | Adds no hosts |
| Entry in `allowed_hosts` | Optional field | Not enough | Works, one entry per server domain | The list that applies |

Three readings of the table are worth spelling out.

*The two flags are not symmetrical.* `allow_mcp_servers` can be replaced by listing each MCP server domain in `allowed_hosts`. `allow_package_managers`, which permits PyPI, npm and similar registries, has no such replacement when `packages` is used: a listed registry does not satisfy the requirement.

*The web tools draw hosts from one environment setting.* Turning on both flags leaves `web_search` and `web_fetch` with exactly the hosts they had before.

*The host list is shared.* A host entered so that a web tool can read it is also open to the sandbox. There is a single `allowed_hosts` list for both.

One group of controls sits outside the environment. `enabled`, `allowed_domains` and `blocked_domains` are set on each web tool's `configs` entry in the agent toolset, not in `networking`. For a job with no need for the web, such as refactoring code that only installs npm dependencies, set `enabled: false` on both tools and use `allow_package_managers: true` for the installs.